Kwame runs Claude Code in `bypassPermissions` mode inside an isolated VM, yet his build cleanup, `rm -rf "$DIR"/*`, keeps getting flagged.

Claude Code treats a glob or trailing slash directly under a shell variable as a critical path, a target it protects from `rm` and `rmdir`. If the variable is empty, the command becomes a removal from the filesystem root. The prompt names the flagged `rm` and says how to rewrite it.

Kwame has two fixes. He can use a literal path, or he can guard each expansion so the shell stops with an error when the variable is unset or empty:

```bash
rm -rf "${DIR:?}"/*
```

When every expansion in the removal is guarded like this, it passes this check. In `bypassPermissions` mode it then runs without a prompt, unless another critical-path check flags it.